A fitness-coaching company already runs Enterprise Frontier Safeguards on Amazon Bedrock for one product, with a bucket set up for it. A second team is launching a meal-planning assistant on Claude Platform and proposes pointing it at the same bucket to save setup time.

That reuse is ruled out. Customer-owned storage, the part of the Enterprise Frontier Safeguards (EFS) beta that keeps a workspace's Sealed Safety Data in your own cloud account, must not share its Amazon S3 bucket with EFS on Amazon Bedrock.

The meal-planning team creates a different bucket for Claude Platform, along with its KMS key and the IAM roles that give Anthropic access. With CloudFormation or Terraform, one setup file from the Claude Console creates all of these resources.